Claude Science, the beta scientific research tools in Claude, has a further option in HIPAA organizations that have set it up: an Owner can let members run code on their own computers and over SSH. Claude Science is not HIPAA eligible and isn't covered under the organization's Business Associate Agreement, so protected health information must be kept out of it.